Since rules are read dynamically on the next tool use, a new one can be tested as soon as its file exists. Getting there starts with naming the unwanted behavior and working out which tool it involves, such as Bash or Edit. Next comes the event type, such as bash, file or stop, followed by the regex pattern. The rule is then saved in the project root as `.claude/hookify.{name}.local.md`. This sequence is the rule-creation workflow of writing-hookify-rules, a skill in the hookify plugin from anthropics/claude-plugins-official.